To change a teacher plan or worksheet that has already been generated as a Word file, Claude does not touch the generated document itself; direct edits are never allowed. The change goes into `differentiation.json`, and then the original render command is run again, which instantly re-renders all of the documents:

```bash
bash scripts/render_all.sh differentiation.json "$OUTPUT_DIR"
```

This revision procedure is defined by the Word path of the k12-lesson-differentiation skill in Anthropic's anthropics/k12-teacher-skills GitHub repository.